The `id_tokens:` block in the Amazon Bedrock job for Claude Code GitLab CI/CD (beta) is what GitLab uses to mint the job's OIDC token. GitLab exposes that token to the job as `GITLAB_OIDC_TOKEN`.

```yaml
  id_tokens:
    GITLAB_OIDC_TOKEN:
      aud: https://gitlab.example.com
```

The `aud` key is the token's audience. Set it to the audience value configured on the IAM OIDC identity provider in AWS, for example the GitLab instance URL.